**Q: A colleague told me that Anthropic's dcf-model skill wants a citation on every typed-in number, even the share price. Did she get that right?**

She did. The dcf-model skill in the anthropics/financial-services repository requires a cell comment on every hardcoded value in the DCF model, in this format:

```
Source: [System/Document], [Date], [Reference], [URL if applicable]
```

Its examples cover stock price, shares outstanding, historical revenue, beta and consensus estimates. Three of the sample comments read:

```
Stock price: Source: Market data script 2025-10-12 Close price
Shares outstanding: Source: 10-K FY2024 Page 45 Note 12
Beta: Source: Market data script 2025-10-12 5-year monthly beta
```

The URL is the one part of the format marked as needed only if applicable.